`resource_details.type` is an enum on the `anthropic_access` event, the entry that Access Transparency makes in the Compliance API Activity Feed when an Anthropic employee views covered content. It states the kind of resource, and `message` is currently its only value. The enum is extensible, so future resource types can be added. Next to it, `resource_details.id` identifies the accessed content and is either a string or null.

```json
"resource_details": { "type": "message", "id": "msg_1234ABCD" }
```